Hannah's provisioning script splits every AWS key ARN on colons to pull out the region, then sends it as a separate value. A reviewer asks whether that parsing step is needed at all.

With the Claude API's Create External Key endpoint (`POST /v1/organizations/external_keys`), which registers a KMS key config for an organization, it isn't. `region` is optional and is derived from `kms_arn` when omitted. In Anthropic's example, the request's `provider_config` holds only `kms_arn` and `type`, and the response contains:

```json
"provider_config": {
  "kms_arn": "arn:aws:kms:us-east-1:111122223333:key/abcd1234-5678-90ab-cdef-000011112222",
  "type": "aws",
  "region": "us-east-1",
  "role_arn": "arn:aws:iam::111122223333:role/anthropic-cmek"
}
```

The `us-east-1` value matches the region inside the ARN. Hannah can delete her parsing code. She shouldn't copy `role_arn` into requests just because the example response shows it: that field is deprecated and ignored, and it should be left out.